**Questions and answers: checking raw Zoom recordings with ffplay and ffmpeg**

**What are these files, and where do the commands come from?** They come from "Raw Recording", a use-case guide under the general skill of the Zoom plugin, a partner-built Claude plugin in Anthropic's knowledge-work-plugins GitHub repository. Raw recording captures audio and video frames from the Zoom SDK without processing, for use in custom recording solutions, AI processing and media pipelines. The guide's examples work with a YUV video file and a PCM audio file.

**How can the video be viewed before it is converted?** The guide plays it with ffplay, stating the frame size, the pixel format and the raw format on the command line.

```bash
ffplay -video_size 640x360 -pixel_format yuv420p -f rawvideo video.yuv
```

**Is 640x360 always the right size?** No. The guide says to adjust the dimensions to match the output. The size can be set at capture time, as in its Windows example, which calls `setRawDataResolution(ZoomSDKResolution_720P)` on the helper from `GetRawdataRendererHelper()` before subscribing to `RAW_DATA_TYPE_VIDEO`. Windows uses the same API as Linux and subscribes after the meeting is joined.

**Which command turns the video alone into an MP4?**

```bash
ffmpeg -video_size 640x360 -pixel_format yuv420p -f rawvideo -i video.yuv -c:v libx264 output.mp4
```

**How is the audio played?** ffplay handles the PCM file as well, with these options.

```bash
ffplay -f s16le -ar 32000 -ac 1 audio.pcm
```

**Can picture and sound be joined in one file?** Yes. One ffmpeg command takes both inputs and ends with `-c:v libx264 -c:a aac -shortest output.mp4`.

```bash
ffmpeg -video_size 640x360 -pixel_format yuv420p -f rawvideo -i video.yuv \
       -f s16le -ar 32000 -ac 1 -i audio.pcm \
       -c:v libx264 -c:a aac -shortest output.mp4
```